**Q: Our domain requires SSO and has two identity providers. One employee is offered neither on the Claude sign-in page. Can she use Google or email instead?**

She can't. On a domain that requires SSO, someone offered no identity provider on the sign-in page can't sign in with email or Google either. If she should have access, add her to the identity provider's SCIM directory (the users and groups it syncs), or set the identity provider back to "Everyone at its domains".

For the same reason, don't hide every identity provider on such a domain unless everyone signs in from your identity provider's app dashboard. This applies to split domains, in beta for parent organizations enrolled in centralized management, on Enterprise plans and Claude Platform.